**A company sign-in that fails before the login page appears**

Priya maintains an internal MCP server whose users sign in through Microsoft Entra ID's multi-tenant `organizations` endpoint. When she tests it with the MCP Inspector, no login page opens, and she sees `Issuer mismatch in authorization server metadata`.

This is the Inspector's issuer check. During OAuth discovery, the Inspector fetches the authorization server's metadata to learn its endpoints and supported grants. It requires the `issuer` in that metadata to equal the URL the metadata was fetched for, as RFC 8414 §3.3 specifies, and discovery fails when the two differ.

A mismatch is not always a mistake. Some providers publish a non-matching issuer on purpose: Entra ID's multi-tenant `organizations` and `common` endpoints name a `{tenantid}` template. If Priya trusts the authorization server, the per-server setting **Skip issuer metadata validation** relaxes that discovery check.